# Inventory: what Claude Code stores locally after an Enterprise Admin Console sign-in

When a developer signs in to an organization so that Claude Code in the terminal follows its Enterprise Admin Console settings, several items remain on the computer, among other files.

**Organization sign-in, and gateway or Amazon Bedrock proxy sign-in.** These are in Claude Code's credential store, which differs by platform:

* macOS: the Keychain, or `.credentials.json` in Claude Code's configuration directory if the Keychain refuses the write
* Linux: `.credentials.json` in the configuration directory
* Windows: that file or Windows Credential Manager

**In-app Google, Workforce Identity, and Entra ID sign-ins.** These use the same store. On macOS, the tokens sit in an encrypted file in the `.credentials.json.sealed` folder of the configuration directory, and the store keeps only that file's key. After 30 days without use, Claude Code deletes the file. For Workforce Identity, the stored items are the Google Cloud access token and, if the identity provider returns one, its refresh token. The identity provider's ID token is not stored.

**A copy of the settings.** It is in the configuration directory, `~/.claude` by default. The connection and the OpenTelemetry collector's address and headers are not in it.

**A record of where the connection sent requests.** It is in `~/.claude.json` and holds the organization's ID but no credentials. The rest depends on the setup:

* Cloud provider: the provider, region, project, resource, base URL host, AWS profile, and Amazon Bedrock inference profiles, which can include an AWS account ID
* Gateway: its host
* Identity-provider sign-in to a gateway or Amazon Bedrock proxy, or in-app Workforce Identity sign-in: the identity provider's address
* In-app Entra ID sign-in: Microsoft's sign-in address with the tenant ID